# Briefing for administrators: Claude Code 2.1.282

This briefing covers four items in the Claude Code 2.1.282 changelog that concern people who deploy or support the tool.

**Chrome beside a managed MCP file.** A new managed setting, `allowClaudeInChromeWithManagedMcp`, lets `claude --chrome` run alongside an exclusive `managed-mcp.json`. When Chrome is blocked, the error message now names this setting, so a user who reports the error can quote it.

**Windows and WSL policy handling.** An admin policy in HKLM or `managed-settings.json` may exist but be invalid or unreadable. As of 2.1.282, a policy in that state still keeps two user-writable sources from applying: HKCU, and `/etc/claude-code` under WSL. If users report that settings in those locations have no effect, check whether the admin policy is present and whether it is valid and readable.

**Gateway readiness.** The Claude apps gateway gained `store.readiness_grace_seconds`. With it, the `/readyz` endpoint can keep reporting ready through a short Postgres outage, a database failover being the example the changelog gives.

**GitHub App status for cloud sessions.** Settings › Connectors › GitHub now carries the status of the Claude GitHub App. The page shows whether the app is installed and reachable for the user's account, and it gives steps to connect, install or reconnect. Users with GitHub trouble in a cloud session can be sent there to read the status.